**`/status` in the Claude Desktop Code tab**

The `/status` command reports which version of Claude Code a session is running. Type it in a local session in the **Code** tab, the part of the Claude Desktop app where Claude Code runs:

```
/status
```

In the output, look at the row labeled **Claude Code**. It holds a version number such as `2.1.286`. That number belongs to the copy of Claude Code that the local session uses, which carries a version number of its own.